Trust in every other allowed Model Context Protocol (MCP) server is the precondition for listing a private address in self-hosted Claude Managed Agents, because those servers are able to redirect requests to it. A second requirement is that the address appears in the target server's certificate. You take this route when someone else controls the server's DNS records, or when it sits in a range other than `10.0.0.0/8`, `172.16.0.0/12`, or `192.168.0.0/16`. The agent's MCP server URL then uses the IP address, which is first entered in `mcp.allowed_hostnames` with the change applied.